Argument shorthand has to be spelled out as JSON Schema when a custom tool leaves the Claude Agent SDK for Claude Managed Agents (beta). A Python `@tool` that listed `{"city": str}`, or a TypeScript `tool()` that used zod's `{ city: z.string() }`, now describes its input as `{"type": "object", "properties": {"city": {"type": "string"}}, "required": ["city"]}`. That schema sits in an entry of the agent's `tools` with `"type": "custom"`, a `name`, and a `description`. The key that holds it is `input_schema`.